The footer of a tutoring marketplace's admin panel has two links for its engineers, labeled "Anthropic Docs" and "Anthropic Help Center." A developer refreshing the panel wants the names and addresses that replaced them.

Both were changed on September 16, 2025, when Anthropic unified its developer offerings under the Claude brand:

| Before | After September 16, 2025 |
|---|---|
| Anthropic Help Center, support.anthropic.com | Claude Help Center, support.claude.com |
| Anthropic Docs, docs.anthropic.com | Claude Docs, docs.claude.com |

The help link becomes support.claude.com. The docs link has one more step in its history: on November 19, 2025, a new documentation platform launched at platform.claude.com/docs, and docs.claude.com was set to redirect there. The rebrand left API endpoints, headers, environment variables, and SDKs the same, so only the footer needs editing.